**Got three separate clips, want one vertical video. Can Picsart Media Studio stitch them?**

It can. Editing and assembling videos is one of the six uses given for Picsart Media Studio in its Claude marketplace listing, and the sample prompt describes this job: "Join these three clips into a 9:16 video with a transition on every cut."

That single request sets the number of clips, the 9:16 aspect ratio (the tall, vertical format), and a transition at each cut. Transitions are among the plugin's built-in elements, alongside templates and looks. The assembled video comes back as an editable scene that you can refine and render again.